**Does Claude Code's prompt audit only look at CLAUDE.md? Can I point it at one skill?**

It looks at much more, and you can narrow it. With no argument, `/doctor prompt-audit`, the command that checks instruction files for outdated or conflicting content, covers CLAUDE.md, CLAUDE.local.md, and AGENTS.md files. It also includes the rules, skills, commands, subagents, and output styles stored under `.claude/` and `~/.claude/`.

To limit it to a single file or directory, add that path after the command:

```text
/doctor prompt-audit .claude/skills/deploy
```

That example audits only the `deploy` skill directory. The command requires Claude Code v2.1.283 or later and the bundled `/claude-api` skill to be turned on.